"Price the tail, not the median" is a rule for comparing Claude models: test them on the hardest tenth of the workload. On a typical task every model looks similar and the cheapest looks best, yet the bill is decided by the tasks the cheap model fails. The tail, meaning the hardest and most expensive tasks, is also where money goes when nothing fails. On one 20-problem research run, two problems carried 43% of the spend.